**Q: Where in the Claude Academy API course do they teach PDFs and prompt caching?**

Both are in the "Features of Claude" module of "Building with the Claude API" on Claude Academy. The module opens with extended thinking, then moves to image support, PDF support and citations. Prompt caching gets three lessons: "Prompt caching", "Rules of prompt caching" and "Prompt caching in action". The last lesson is "Code execution and the Files API". The module closes with "Quiz on features of Claude", which takes about 5 minutes and is quiz 5 of the course's 8. The next lesson after that quiz is "Introducing MCP", which opens the Model Context Protocol module.